**Managed Agents and its role as the default for agents**

Claude Managed Agents (beta) holds a specific position among the ways to build on Claude Platform: when the thing being built is an agent, it is the surface chosen by default. That default has a limit. Managed Agents is offered on some platforms and missing from others, so it applies only where the developer's platform includes it. The Messages API is a separate surface from Managed Agents.